With Fine-grained Tool Streaming, the Claude API delivers a tool's inputs as they are written. The feature places a responsibility on the client: the JSON it receives may be partial or invalid, and the client code has to handle both cases. Availability is a separate point to check before relying on Fine-grained Tool Streaming.